Fewer acceptances come at the price of a step you can't reverse on your own. When your customers are served from multiple unconnected Claude organizations and you plan to give them zero data retention (ZDR), you can either have an admin agree to the terms in every organization or combine them so one agreement suffices. Choose first. For the combined route, look for reasons to wait before visiting https://portal.anthropic.com/linked-accounts, where Anthropic's Verification Portal handles linking organizations.